Four monitoring questions map to different features on Claude Models on Google Cloud (Anthropic managed). For capping spend at the organization or workspace level, go to spend limits in the Claude Console. For tying activity to an end customer, use user profiles. For reading rate limits from code, call the Rate Limits API. For consumption and cost reporting, there's the Usage and Cost Analytics API (beta), plus the legacy Usage and Cost API, of which only the usage endpoint is available.